**Q: The proofs in the openshell-policy quickstart only mean something if OpenShell enforces policies the way its prover reads them. Is that agreement tested?**

Partly. The architecture document says the design rests on the prover and the enforcer reading a policy the same way, and that one case where they did not was found by hand. Today `test_real_prover.py` pins the prover's answers, and `make enforce-check` samples the enforcer's. The document proposes something stronger: a table of rule shapes run through both, with the enforcer's Rego evaluated at the pinned version, as OpenShell's own `runtime_parity` test does. That would make agreement a gate for every upgrade. It remains an open point in this claude-quickstarts reference for Claude Managed Agents sandboxes.